The example driver in Anthropic's Computer Toolset Quickstart, the code that runs the model's desktop calls over VNC, implements ten tools: `screenshot`, `left_click`, `right_click`, `double_click`, `triple_click`, `mouse_move`, `scroll`, `type`, `key` and `wait`. It leaves out seven: `zoom`, `left_click_drag`, `left_mouse_down`, `left_mouse_up`, `middle_click`, `hold_key` and `cursor_position`. The Anthropic SDK supplies the rest of the machinery, namely the tool schemas, the refusal of tools the driver doesn't implement, and the tool runner.